**Q: When a team at Anthropic proposes a new AI agent, how does the security review size up the risk?**

Anthropic's review process asks four questions of each agentic use case, as Deputy CISO Jason Clinton lays out in "Zero risk isn't the job: a CISO's guide to agentic AI":

1. What untrusted content does it ingest?
2. What actions can it take, and on whose behalf?
3. What is the blast radius if it is misaligned?
4. What observability do I have?

Clinton says the four answers together give a picture of the risk. Deciding what to do about that picture falls to the principle of least agency, which means granting the narrowest capability that still completes the task.